**Q: Where does the renewed key pair go on Kubernetes? Our MCP tunnel for Claude Enterprise was deployed with Helm and I can't tell what to update.**

It goes into the `tunnel-tls` Secret, the one that `serverCertSecret` names. After the new certificate passes its checks, run this from the directory that holds the new `tls.crt` and `tls.key`:

```bash
kubectl -n mcp-tunnel create secret generic tunnel-tls \
  --from-file=tls.crt --from-file=tls.key --dry-run=client -o yaml |
  kubectl -n mcp-tunnel patch secret tunnel-tls --patch-file /dev/stdin
```

The first half renders the Secret as YAML without creating it, and the second half patches the existing Secret with that YAML. An install with another install name uses that name instead of `mcp-tunnel`. Write the files to each install of the tunnel; the proxy loads the new certificate with no restart.